A travel itinerary builder crashes with an out-of-bounds failure when its handler is asked to add a stop after line 12 of a file that has only 8 lines. The app uses the memory tool on the Claude API, where Claude requests file operations and the application runs them.

For the `insert` command, which places `insert_text` after line `insert_line`, the valid range is `[0, n_lines]`, where `n_lines` is the number of lines in the file. Both ends are allowed: `0` inserts at the beginning, and `n_lines` inserts after the last line. Any other value should produce this error:

```text
Error: Invalid `insert_line` parameter: {insert_line}. It should be within the range of lines of the file: [0, {n_lines}]
```

For the itinerary, the message names 12 as the invalid value and `[0, 8]` as the range. The handler puts it in the tool result's `content` and sets `is_error` to `true`.